**Older user profile beta values in Anthropic Ruby SDK 2.18.0**

`user-profiles-2026-08-18` and `user-profiles-2026-09-04` are beta values for older formats of user profiles. As of Anthropic Ruby SDK 2.18.0, released 2026-12-07, passing either one to the beta user profiles resource returned that older format. The SDK's types for the resource do not describe that format. In that version the types followed the generally available resource's fields plus `policy_attestations`, and the resource sent no beta value by default.